**Using `daemon` commands when `claude` is aliased with a flag**

An alias that places a flag directly after `claude` affects whether the Claude Code `daemon` subcommand, which handles the background-session supervisor, will run. In general, a flag positioned before `daemon` prevents the subcommand from running. The exceptions are a leading `--dangerously-skip-permissions` or a leading `--allow-dangerously-skip-permissions`, both of which route to `daemon`. A user whose alias adds the first of these effectively runs `claude --dangerously-skip-permissions daemon <subcommand>`, and that form executes the subcommand.